Sofia relabeled some transactions by hand because she disagreed with how the platform had categorized them. Now she is writing accounting rules and needs to know which label a rule will see: hers or the system's.

According to the `tres-erp-rule-suggestions` skill in the TRES Finance plugin for Claude Code, Tres Finance transaction tags come from two sources. Classification activities are system-assigned and live in `tx.classification.activity`; examples are INTERNAL TRANSFER and STAKING REWARDS. Custom activity labels are user-assigned and live in `tx.customActivityLabel.labelValue`. The skill says both are equivalent for the rule engine's `tags` filters, so a rule can filter on either kind. Where a transaction has both, the custom label overrides the classification, so Sofia's label takes priority. To collect tags, Claude groups `subTransaction` by each field in turn, with an `aggregationLimit` of 100 for each query.